**Two requests for one question, and the second is bigger**

Rafael's sailing-club bot answers weather questions with a lookup function. In his traces, a single question produces two Claude requests, and the second has more input tokens although the member typed nothing new.

This is a normal loop in the Claude Python SDK's tool runner, `client.beta.messages.tool_runner()`, seen through OpenTelemetry tracing (beta; attributes can change between versions). The `anthropic.messages.create` span in which Claude asks for a tool ends with `anthropic.message.stop_reason=tool_use`. In content mode, which records messages and is set with `open_telemetry={"traces": {"content_mode": "content"}}`, its `gen_ai.output.messages` holds a `tool_call` part with the arguments Claude chose. The final request ends with `end_turn`.

The later request also carries the tool call and its result, so `gen_ai.usage.input_tokens` grows. In one run on `claude-sonnet-5-5` it rose from 397 to 484, which is the visible cost of the round trip.